Moving PHP code from the direct Claude API to Amazon Bedrock calls for two checks on the `model` argument. First, the model has to be offered: Claude Opus 5.6, Claude Sonnet 5.6, Claude Fable 5.2 and Claude Mythos 5.2 are absent from the Anthropic PHP SDK's Bedrock client, `MantleClient`. Second, the ID has to carry Bedrock's prefix, which is `anthropic.`, as in this argument for Claude Opus 5.5:

```php
model: 'anthropic.claude-opus-5-5'
```